**An unexplained "bound to a different conversation" error**

"The block is bound to a different conversation" is the 400 message the Claude API returns when a `thinking` block fails the prefix check. With preserved thinking (on `claude-opus-5-6`, for example), that check confirms that the content before the block is unchanged since Claude produced it. The message names the change where the API can tell. If it names none, you have to compare the requests yourself. One cause to check is a compaction block that was sent while the messages it summarizes stayed in the history.